**Q: Our platform team likes to turn off logging features during load tests to cut noise. Is it fine to disable the Compliance API for an hour on an organization that runs Enterprise Frontier Safeguards?**

No. With Enterprise Frontier Safeguards (EFS, in beta) on Claude Models on Google Cloud (Anthropic managed), the Compliance API needs to be on before the first request reaches an EFS workspace, and it needs to stay on. A request sent while it's off might have no Transcript, and turning the API on afterward might not change that. A Claude Console organization with EFS can't turn the Compliance API off itself anyway. To check its state, open the Compliance page at platform.claude.com/data-controls/compliance and look at the **Compliance API** toggle.